Until December 14, 2026, sandbox code meets the restrictions in just three places, regardless of which organization's key it sends. It gets 403 for changing memory stores or memories through the Claude API, 403 for an `mcp_oauth` vault credential create or update that carries a `refresh` block (C# and Go: `Refresh`), and 400 for validating an `mcp_oauth` credential, or 400 or 403 when the key comes from outside the session's organization. These are the "already fails" errors of `limited` cloud sandboxes in the Claude Managed Agents beta; the remaining errors follow in stages from that date.